**Q: Say Claude makes three strict tool calls in one turn and the second doesn't fit its schema. What actually comes back?**

A strict tool is one marked `strict: true`, which puts its input under schema enforcement. On Claude models later than Claude 5.5, when a response stops with `schema_enforcement_failed`, the Claude API leaves out the call that doesn't match, along with every call after it. Calls that came earlier can stay.

In your scenario, the second and third calls are omitted, while the first might still be in `content`. Streaming adds a wrinkle: the failed call's block can remain open, so don't rely on seeing it close. Any surviving call shouldn't be executed, because tools are to be run only when the stop reason is `tool_use`.